Estimating the cost of a Claude workload can take more than the base token prices, such as the $5 input and $25 output per million tokens of Claude Opus 4.8. Batch requests are discounted, and prompt caching has its own rates, with cache read prices that vary from model to model. Anthropic collects these figures in one complete list, the Claude Platform Pricing page: https://platform.claude.com/docs/en/about-claude/pricing.